When a Model Context Protocol (MCP) server requests input, an application on the Claude Agent SDK for TypeScript can handle the request in code. That ability came in version 0.2.76, through MCP elicitation hook types and a system message named `SDKElicitationCompleteMessage`. In the same release, hooks and SDK consumers that look at the `ExitPlanMode` tool's input received a new field there, called `planFilePath`.